A borrower has asked its lender to relax a loan condition, and the analyst at the direct lending fund must work out how the request compares with what was first agreed. Dozens of other loans need watching too. For private credit firms, Anthropic's guide "The AI Investment Firm" names the distinctive process as covenant and borrower monitoring across the book, with each amendment and waiver request read against the original terms. Covenants are the conditions a borrower agrees to in the loan. The guide's starting points with Claude for private credit are financial spreading, the credit model and the credit memo. The analyst's firm would begin with that underwriting work, and the borrower's request falls under the monitoring process, checked against the loan's original terms.